A nightly, unattended job tunes a port authority's shipping-notice translator built on the Claude API. During daytime sessions the developer picks from tidy option lists with a type-your-own choice at the end; in the headless run those lists are missing.

The lists come from `AskUserQuestion`, the tool that eval hill-climbing (the run-read-change-rerun workflow reached through the `/claude-api hillclimb` command) uses when a decision is needed. It presents questions with concrete options and appends a free-text option automatically. A hand-written "Other" entry is therefore left out of the options, since the tool already supplies that route.

`AskUserQuestion` is not always available, and headless runs are an example of where it can be absent. In that case the workflow falls back to asking one short question at a time, which explains the difference the developer noticed.